**Workspace trust and hooks in interactive sessions**

Workspace trust is a check that Claude Code makes before it runs any hook (a handler that executes automatically at a lifecycle event) from a settings file. In an interactive session, hooks from every settings file are held back until you accept the workspace trust dialog. That includes the hooks in your own `~/.claude/settings.json`. Accepting the dialog for the folder itself is enough, as is accepting it for a parent directory whose trust extends to that folder. Non-interactive sessions follow a different rule and skip the dialog.